An IT administrator at a small software studio keeps an inventory of every add-on the staff use with Claude. For each entry he records which parts come in the package and which address it talks to. A new request has come in for a tool that searches for APIs.

That tool is the Orbit by Postman API and MCP Server plugin, and its Claude marketplace listing names two parts under "What's included." The first is Orbit, which connects to `mcp.buildwithorbit.ai`. The second is discover, which discovers APIs using Orbit's agent-friendly search.

His inventory entry therefore has two lines. One records Orbit along with its address, `mcp.buildwithorbit.ai`, and the other records discover as the part that performs the API search.